Whether a legal team's Claude pilot is working can be judged with two measures used together: the share of occasions on which a lawyer keeps Claude's draft with no meaningful rewrite, and time saved, found by comparing cycle time on the pilot job before Claude and after. Criteria are defined in advance and applied while champions run real workflows on real matter data. Anthropic describes this measurement under Phase 2, Pilot, of its Claude for legal adoption roadmap.